**Q: My fingers live on J and K. Can I move through Claude Code's option lists without reaching for the arrow keys?**

You can by default. Claude Code's generic select and list components use the `Select` keybinding context, where J or Ctrl+N moves to the next option and K or Ctrl+P moves to the previous one, alongside the arrows. The full set of actions and default keys is:

| Action | Default |
| :- | :- |
| `select:next` | Down, J, Ctrl+N |
| `select:previous` | Up, K, Ctrl+P |
| `select:pageUp` | PageUp |
| `select:pageDown` | PageDown |
| `select:first` | Home |
| `select:last` | End |
| `select:accept` | Enter |
| `select:cancel` | Escape |

The paging actions move one page of options at a time. To change a key, add a `Select` block to `~/.claude/keybindings.json`.